Two services sit behind a language-learning app. Quick grammar hints come from Claude Haiku 4.5, and long essay feedback comes from Claude Opus 4.5. Both Claude API callers give the model a fixed token allowance for reasoning, and a new teammate proposes deleting that allowance as outdated.

It should stay for now. The allowance is `budget_tokens`, part of extended thinking (`thinking.type` set to `"enabled"`). Claude Opus 4.5 and Claude Haiku 4.5 have only extended thinking; adaptive thinking, which sets depth through `output_config.effort`, isn't available on them. Their Python requests keep this form:

```python
thinking={"type": "enabled", "budget_tokens": 10000}
```

The budget comes out when a service moves to a model that has adaptive thinking, such as Claude Sonnet 4.6 or Claude Opus 4.6. The essay service has a reason to plan that move, because Claude Opus 4.5 is deprecated.